Agent Skills, the filesystem-based packages that give Claude specialized instructions and scripts, need an environment where Claude can read files and run bash commands. On the Claude API, that environment is a container, and it belongs to a tool that the Messages API request must include. Naming Skills in `container.skills` is not sufficient on its own: the required companion is the code execution tool.